**We have a finance auditor who should look at our Claude Enterprise configuration but not touch anything. How do we set that up?**

Use a custom role and set the relevant admin permission areas, such as Billing, to "Can view" on the role's Permissions tab. At that level, the member sees the same pages and settings as a person who manages the area, but every control is disabled or displayed as read-only. It's a good fit for finance auditors, compliance reviewers, security teams, or anyone else who has to see configuration without altering it.

Be careful with Analytics, which is an exception: its "Can view" level isn't read-only. Also, the auditor's own role must be set to "Custom," and they must be in a group assigned to the custom role.